A backend developer named Tomás often starts coding tasks from his phone on the train, and sometimes from his laptop browser. His company has set up Claude Code to run on its own machines, and he wonders whether a task started from his phone would end up somewhere different.

With Claude Code self-hosted environments, which run sessions on an organization's own infrastructure, the starting point does not change where the work happens. A session started from the web, mobile, desktop or a routine runs inside the organization's network. There it sits next to the company's internal services, toolchains and security controls, instead of on Anthropic-hosted infrastructure. Tomás's phone-started session therefore executes in the company network, as one begun at his desk would. Anthropic announced the feature in public beta on August 6, 2026.